Mei manages a small data team at a travel startup. Before approving another tool, she asks the analyst who proposed it a simple question: what is this meant to do for the team, in the words of its own listing?

The tool is the dbt plugin in the Claude marketplace, and its listing states its purpose directly: "Make dbt a native part of your AI workflow that helps you understand your project, ship changes, and answer questions from your data faster, with full context and less friction." That sentence names three aims, which are understanding the dbt project, shipping changes to it and answering questions from its data. The speed, the full context and the reduced friction are the listing's claims, so Mei can treat them as things to check during a trial. The listing is at claude.com/marketplace/plugins/dbt.